**Token cost of the progress-update prompt**

The progress-update prompt for Claude Opus 5.6 is added to the system prompt of an agentic coding application:

```text
Before you start, tell the user in a sentence or two what you plan to do. While you work, give the user a short update alongside your next tool call whenever you start a major new part of the work, change your plan, or launch something slow.
```

With this text in place during Anthropic's testing, the model reliably shared its plan first. Output token use rose by about 10 percent.